**If my `left_click` returns a note like "menu opened", does that replace what Claude would normally see?**

It's added, and nothing is replaced. In the SDK browser toolset (beta, Python and TypeScript), action members that return nothing or one line produce a short confirmation such as `Clicked.`. Your line follows in its own text block.

Other members are rendered differently. For `screenshot` and `zoom`, Claude gets one image block. For `navigate`, it reads `Navigated to {url} — {title} (HTTP {status})`. String members such as `get_page_text` pass their string along, and an empty string shows up as `(empty)`. Each successful result then ends with a `browser_state` block built from your driver's state report.